An architecture firm's automation lets Claude operate a drawing-export program by mouse and keyboard. Moving it to Claude Opus 5.6, the engineer plans to change only the tool's type string and keep the name, the screen dimensions and the beta header as they were.

That plan carries over too much. Claude Opus 5.6 rejects `computer_20251124` with a 400, and the Claude API's replacement has a smaller declaration:

```json
{"type": "computer_toolset_20260801"}
```

It takes no beta header, no `name` and no display size, so the engineer removes all three. The agent loop, the code that receives Claude's tool calls and carries them out, must also be updated to handle member tool calls from the toolset.

The same replacement applies on Claude Sonnet 5.6, on Claude Opus 5.5 on the Claude API, and on Claude Fable 5.2 and Claude Mythos 5.2 outside Amazon Bedrock.